EFS terms and ZDR terms are accepted separately on Claude Platform. A platform whose customers apply to Anthropic for Enterprise Frontier Safeguards (EFS) accepts the EFS terms while setting up its organization, and earlier acceptance of the zero data retention (ZDR) terms doesn't remove that requirement. A second preparation applies to a non-promptable offering only: the platform checks which customers it can serve with EFS before it sends any links.